**I'm a senior associate and the source tags on every cite make the draft look cluttered. Why won't the brief-section-drafter skill tidy them away?**

The skill, from the litigation-legal plugin in Anthropic's claude-for-legal repository, instructs Claude never to strip or collapse the tags that show where each citation came from. Its reasoning is that they are the reviewing attorney's fastest signal about which citations to Shepardize first, before the brief is filed. According to the skill, citations tagged `verify`, namely `[web search — verify]` and `[model knowledge — verify]`, carry a higher fabrication risk than citations retrieved from a research tool such as `[Westlaw]` or `[CourtListener]`. Those `verify` citations are the ones to check first.